**How do I change API timeouts in the Python Agent SDK? I'm not sure where to set them.**

You set them with environment variables. The Python Agent SDK runs Claude Code as a CLI subprocess, and that subprocess reads several variables that govern API timeouts and stall detection. You hand them over through the `env` field of `ClaudeAgentOptions`, with each value written as a string:

```python
from claude_agent_sdk import ClaudeAgentOptions

options = ClaudeAgentOptions(
    env={
        "API_TIMEOUT_MS": "120000",
        "CLAUDE_CODE_MAX_RETRIES": "2",
        "CLAUDE_ASYNC_AGENT_STALL_TIMEOUT_MS": "120000",
    },
)
```

This example gives each request attempt 120000 milliseconds to receive response headers, allows at most two API retries, and sets the watchdog for stalled subagents to 120000 milliseconds.